Rate limits become the bound on a Claude API job's finish time once two levers are in place. The first is concurrency, running the job's independent tasks at the same time. The second is packing, placing several items in one request where the task allows. After both, how soon the job can complete is governed by the rate limits, so look up the current limits when planning or estimating such a job.